`AnthropicVertex`, in its latest version, handles end-customer attribution on Claude Models on Google Cloud (Google managed). You give it a user profile ID through its user profile argument, and the client sends that value as a header:

```
anthropic-user-profile-id: uprof_011CZkZCu8hGbp5mYRQgUmz9
```

On this platform the ID belongs in the header only, so don't place it in the request body.